CLAUDE.md in anthropics/anthropic-sdk-rust names two readers for the docs, comments and messages of the Anthropic SDK for Rust. One is an SDK engineer who knows little Rust, and the other is a Rust engineer who is new to this API. For both, the file asks for full sentences and the standard technical terms: returns, deserialize, symlink, localhost and cancel safe. It points to the docs of tokio or reqwest as examples of this style.